Model names and IDs in Claude Code no longer carry a suffix that does nothing for the model in question. Version 2.1.311 removed it, along with its label, on models where it has no effect, while Claude Code continues to accept it when it is supplied. The suffix concerned is `[1m]`.